A developer choosing how to work with the Claude API can match the task to one of four official Anthropic tool categories. Calling Claude from a shell script or terminal points to the `ant` CLI. Writing application code against the Messages API points to a client SDK. Defining workspaces or agents as code is the job of the Terraform provider. Reaching Claude through a different framework's interface, such as the OpenAI SDK surface, falls under libraries and integrations.